A developer wiring up a nightly export at a trading firm notices that his request for past balances came back labelled with a type he did not expect, and he wonders whether he triggered the wrong thing.

He did not. According to the tres-report-advisor skill in the TRES Finance plugin for Claude Code, running Asset Balances + Time Capsule produces a report of type `HISTORICAL_BALANCE` in the backend. That report reconstructs balances for the chosen date and needs no earlier commit on that day. A commit is a snapshot of the data that TRES collected at a given time. The Archives report, `ARCHIVED_BALANCES`, works differently: it can only return data when an actual commit snapshot exists. When no commit was made on his target date, `HISTORICAL_BALANCE` still has figures and `ARCHIVED_BALANCES` does not.